**Repeating `$.ui.place` with the same `id`**

`$.ui.place` does not duplicate rows. In a Claude Code mod (v2.1.314 or later), a second call that uses an `id` whose row is still in the terminal transcript adds nothing new. It resolves with the `requestId` of the row already there. Repeating the call is not how the content gets updated; to change what the row shows, the mod redraws the row.